**Q: What is J.Crew's Style Advisor, and when did it come out?**

J.Crew launched Style Advisor on November 12, 2026. It is an AI stylist on JCrew.com that uses Anthropic's Claude models to help customers shop by complete outfit instead of by individual product. A shopper tells it what they need, and the answer comes back as a whole look, with pieces that go together, taken from J.Crew's own photo shoots. J.Crew's team built it with Claude Code and used several Claude models, from Fable to Haiku, for different parts of the work.